Priya, a freelance developer, has written a script that reads her client's issue tracker in Linear. She has a personal key from her account and is unsure how to present it, since her earlier integration used an OAuth2 token.

The API reference of the linear-api skill, part of the Linear plugin in Anthropic's claude-tag-plugins GitHub repository, says the Linear GraphQL API has a single endpoint, `POST https://api.linear.app/graphql`. The two kinds of credential use different header forms. A personal API key goes into the `Authorization` header on its own, with no "Bearer" prefix:

```
Authorization: ${LINEAR_API_KEY}
Content-Type: application/json
```

An OAuth2 token is sent as `Authorization: Bearer <token>` instead. Priya therefore drops the prefix that her old integration used and posts every query to that one URL.